A hidden comment on a Security posture attestation in claude.ai can still be deleted. Such a comment is a written answer saved before data-handling settings blocked comments for the organization, and it remains stored although the page does not show it. Clearing the attestation deletes it. Attesting again to the security control can also delete it if the save is not refused. An organization that might need the comment should contact its Anthropic account team first.